# Symptom: a Word file added to a project comes back as `text/plain`

**Context:** the Claude Compliance API, available to Claude Enterprise organizations, called with a Compliance Access Key that has the `read:compliance_user_data` scope.

**What you see.** A member added a Word file to a project in claude.ai. In the List project attachments response, its entry reports `text/plain` as the `mime_type`, and its ID begins with `claude_proj_doc_`.

**Why it happens.** Project attachments come in two shapes, and each entry's `type` field names the shape. When claude.ai converts a document such as a Word file to text on adding it to a project, the result is a `project_doc`. Every `project_doc` is plain text, so `text/plain` is the expected value and not a fault.

The other shape, `project_file`, is an uploaded file such as a PDF, an image or a spreadsheet. Those IDs begin with `claude_file_`, or with `claude_proj_file_` when the project uses the new projects experience (where Claude runs the work in remote sessions).

**Fix.** Route each entry by `type`. Send a `project_doc` to Get project document content, and send a `project_file` to Download file content. An exporter that calls one endpoint for all entries is wrong for one of the two shapes.

**Related symptom: no size or hash.** Compare these two sample entries from a response's `data` array:

```json
[
  {
    "id": "claude_file_01UaT9wBcDfGhJkLmNpQrSv7",
    "created_at": "2026-04-10T08:09:10Z",
    "filename": "dashboard_mockup_v1.pdf",
    "mime_type": "application/pdf",
    "size_bytes": 482133,
    "md5": "56367e4d2705cc9c025ad07424e944f0",
    "type": "project_file"
  },
  {
    "id": "claude_proj_doc_01YnT8sBcWvUtXzQpMkRfDgH",
    "created_at": "2026-04-10T08:09:11Z",
    "filename": "requirements.md",
    "mime_type": "text/plain",
    "type": "project_doc"
  }
]
```

Five fields appear on both: `id`, `created_at`, `filename`, `mime_type` and `type`. Only the PDF entry has `size_bytes` and `md5`, so code that requires those two fields breaks on the `project_doc` entry.